Path C1 in the claude-for-manufacturing geometry estimate covers a STEP or other 3D file that arrives with no drawing. The file is imported and read, and nothing is generated; the `origin` is `customer_step` or `hand_entered`. The contract carries a warning for this path: STEP import through the connector is unverified, and so is reading the STEP as text without CAD. A C1 line that also has a drawing is treated as C2, the drawing-based path.